Nadia is building a client for her company's hosted ticketing integration. She sketched separate URLs for each kind of operation, and her prototype crashes whenever a reply turns out not to be one plain JSON document.

Both problems are settled by the Streamable HTTP transport of the Model Context Protocol (MCP), revision 2026-07-28. In this transport, each message is an HTTP POST to a single MCP endpoint, so one URL replaces her list. Replies arrive in one of two forms: a JSON object, or an SSE (Server-Sent Events) stream that is request-scoped, meaning it belongs to the one request that produced it.

Nadia changes her client to POST every message to the same MCP endpoint and to accept both reply forms. It parses a JSON object when one arrives and reads the stream when the server answers that request with SSE.